The `Semantic` and `BM25` columns in the hybrid search evaluation of the Claude Cookbook guide "Enhancing RAG with contextual retrieval" (September 13, 2024) report what share of the retrieved results came from embedding search and what share came from BM25 search. With k as the number of results returned per query, the printed split was 54.6% semantic and 45.4% BM25 at k=5, 57.6% and 42.4% at k=10, and 60.8% and 39.2% at k=20. The semantic share rose as k grew.